**Tracking support access and sharing for Claude Code sessions**

A change to Anthropic support access for Claude Code sessions shows up in the Compliance API activity feed (`GET /v1/compliance/activities`) as an organization-settings update holding boolean before and after values. Its type includes the word "support": `claude_ai_ccr_support_sharing_enabled`. A change to sharing of remote Claude Code sessions on Claude.ai is also boolean but is logged under the shorter `claude_ai_ccr_sharing_enabled`. Look for either one inside a `ClaudeOrganizationSettingsUpdated` activity's `updates`, where the values can also be null.